**Q: My cofounder says `medium` effort is just as smart as `high` on Claude Fable 5.2, only faster. True?**

It's faster, but not equal across the board. Going from `medium` to `high` raised Claude Fable 5.2's scores on most of the coding and knowledge-work evaluations that Anthropic tracks. The price is more tokens and turns that take noticeably longer to finish.

Your cofounder may still be right for your product. `medium` suits interactive coding, chat, and everyday knowledge work. `high` suits hard coding, research, agentic work, and long unattended runs. Compare the two levels on your own evals, and choose `medium` wherever the results hold.